**Comparison: Test Results and Delivery Health for Claude API Telemetry Destinations**

The Claude API's beta Telemetry Destinations endpoints offer two kinds of evidence about how an OpenTelemetry destination is handling what the API sends. One is a test that a caller triggers, and the other is delivery health, which the API records.

| | Test result | Delivery health |
|---|---|---|
| Origin | One test span sent on request | The most recent delivery results the API records |
| Type | `BetaTelemetryDestinationTestResult` | `BetaTelemetryDestinationDeliveryHealth` |
| Timing | Reports the destination's answer to that span | Can lag behind the latest deliveries |

**The test.** A request to `POST /v1/organizations/telemetry_destinations/{destination_id}/test` sends one span called `anthropic.test`, carrying the destination's registered headers. There is a single attempt with no retries. The caller receives status 200 whether the destination answered with a 2xx status or did not, and finds the outcome in `result`. A `result` of type `success` marks a passed test, and one of type `failure` gives the reason in `error`.

**Delivery health.** This record exists at two levels. `BetaTelemetryDestinationDeliveryHealth` applies to a destination, and `BetaTelemetryDestinationSignalDeliveryHealth` applies to one signal of a destination. At both levels the values can trail the newest deliveries.

Delivery health is independent of edits in both directions. Changing a destination's configuration or state does not reset the delivery health fields, so results recorded before an edit are not cleared by it. When the delivery health fields themselves change, the destination's `updated_at` stays the same, so that field does not mark new delivery results.